Safety classifier scores, identifiers, and usage and billing records from a Claude deployment in Microsoft Foundry are kept on Anthropic's systems outside Azure, even under the hosting option that runs inference on Azure. This operational data contains no prompts or completions. The content itself stays put: prompt and completion processing happens on Azure infrastructure, and so does storage of retained content, such as material flagged by Anthropic's safety systems for Anthropic's review. This division applies to deployments using Hosted on Azure.